A customer support platform moves conversations between Claude models, including `claude-opus-5-6`. Its build broke on the test that covers this handoff, although nobody had touched the history code. The test asserts that the API reports no dropped thinking whatsoever.

That assertion is too strict. With the beta header `thinking-binding-controls-2026-08-01`, Claude API responses include `input_transformations`, an array describing thinking blocks that were dropped or let through while invalid. After a model switch, entries with the reason `model_binding_mismatch` or `organization_binding_mismatch` are expected, so demanding an empty array fails a healthy session.

The test should fail only on `prefix_binding_mismatch`, the reason that shows content before a thinking block changed. With a `response` from the Python SDK's `client.beta.messages.create`:

```python
entries = response.input_transformations or []
assert not any(
    entry.reason == "prefix_binding_mismatch"
    for entry in entries
    if entry.type == "thinking_dropped"
)
```

This code suits requests that set `prefix_mismatch_behavior` to `"drop_block"`.